**Allowing a Claude Console organization in Claude Desktop**

To permit Claude Desktop users to sign in with a particular Claude Console organization, open Claude Console, go to **Settings > Organization**, and copy the **Organization ID**. Repeat this for every Console organization that you want to allow. Listing only the ID of your Claude organization isn't enough, since that ID doesn't stand for any Console organization. All of the copied IDs go into one JSON array next to your Claude organization's ID, and that array is the value of the `forceLoginOrgUUID` key in the managed profile.